# Comparing the Two Agents in the `code-quality` Sample Plugin

The standard plugin example in the plugin-structure skill (plugin-dev plugin, repository anthropics/claude-plugins-official) defines two agents for its Claude Code plugin `code-quality`. Both files, `agents/code-reviewer.md` and `agents/test-generator.md`, open with YAML frontmatter holding a `description` and a `capabilities` list. Markdown sections on expertise, process and integration with skills come after it.

| | `code-reviewer` | `test-generator` |
|---|---|---|
| Focus | Bug detection, security analysis, performance, standards compliance, test coverage | Generating comprehensive test suites from code analysis |
| Step 1 | Initial scan for obvious issues | Code analysis |
| Step 2 | Line-by-line deep analysis of changed code | Mapping all execution paths |
| Step 3 | Context evaluation of related code | Designing inputs that cover all paths |
| Step 4 | Comparison against best practices | Assertion design |
| Step 5 | Prioritized recommendations | Writing tests in the project's framework |
| Paired skill | `code-standards` | `testing-patterns` |

The outputs differ in kind. For every file it reviews, `code-reviewer` is to give an overall assessment, critical issues that must be fixed before merge, important issues, suggestions and positive feedback. The tests from `test-generator` are to cover happy paths, edge cases and boundary conditions, and error handling verification, with mock data for external dependencies and clear descriptions.

Each agent file also names a skill. The reviewer's file states that it automatically loads `code-standards` for project-specific guidelines, and the generator's file states that it automatically loads `testing-patterns` for project-specific test conventions.